**How an organization records trust in an external identity provider**

For the RFC 7523 jwt-bearer grant, an organization using the Claude API keeps a record of each external OIDC identity provider that it trusts. The record stores a URL in `issuer_url`, and the match between that URL and a JWT's `iss` claim has to be exact. After a successful call to the Update Federation Issuer endpoint, this record comes back as the response. Its object type is called `FederationIssuer`.